**If a tool turns out not to need an assessment, the `aia-generation` skill still leaves something in writing, correct?**

Correct. In the ai-governance-legal plugin of Anthropic's claude-for-legal repository, Step 0 of the skill tests whether an AI impact assessment is needed. When none of its five standing checks apply and the company's own house trigger is also not met, Claude is told to say: "Doesn't look like this needs a full impact assessment. Here's a one-paragraph record for the file explaining why — in case anyone asks later." Both conditions must hold. The result is a short written explanation for the file in place of a full assessment.